Some Claude API keys are not scoped to a single workspace, so the key alone does not say which workspace is meant. A program written with Anthropic's Go SDK supplies that missing detail as a header while creating its client. The value is the workspace's id, in the form `wrkspc_...`, and it is attached with `option.WithHeader` from the SDK's `option` package. The header to set is `anthropic-workspace-id`.

```go
client := anthropic.NewClient(
    option.WithHeader("anthropic-workspace-id", "wrkspc_..."),
)
```